**Q: Is `anthropic-version` only for Messages calls? My Compliance API and analytics scripts don't send it.**

Add it to those scripts. The `anthropic-version` header belongs on every request to these endpoints, just as in the rest of the Claude API:

- the Claude Enterprise endpoints of the Admin API, meaning user management and spend limits
- the Claude Enterprise Analytics API
- the Compliance API

If you copied your calls from older examples, that may be why the header is missing. Anthropic's guides for these endpoints were updated to show it as of September 1, 2026.